In some Claude Team and Enterprise organizations, no notice about Microsoft 365 write tools appears, and users can't choose Always allow for 11 tools that send email or Teams messages, manage calendar events, or set automatic replies. Neither an admin's Always allow setting nor a first-time installation of the Microsoft 365 connector ends that limit there. This is the behavior for organizations with HIPAA enabled, which aren't part of the changes to the connector's default blocks and limits.